**Is there a guided way to configure a customer-managed key for Claude on AWS, or is it all manual console work?**

Claude Code can help you set it up. Customer-managed encryption keys (CMEK) let your organization use a key of its own, here one held in AWS KMS, with Claude Platform or Claude Enterprise. Enter this prompt in Claude Code:

```text
/claude-api help me configure a customer-managed encryption key with AWS KMS
```

The prerequisites still apply. CMEK must be turned on for your organization, the Compliance API must be on, and Anthropic must have approved the organization for Access Transparency. If your Claude Console sidebar shows "Account managed by AWS", the separate setup for CMEK on Claude Platform on AWS is the one to follow.